**Q: Claude Code printed "Switched to … because … is not available". Did my prompt get lost?**

No, the request was retried. The full form of the message is:

```
Switched to <fallback> because <model> is not available
```

It appears when the model you were on isn't available to your account. Claude Code sent the request again on another model, the one named as `<fallback>`. This can happen even if you never configured a fallback model chain, because Claude Code can switch on its own when a provider such as the Anthropic API or Amazon Bedrock refuses the model.

To choose a model that your account can use, run `/model` in the session. Running `/status` shows which model you're on.